Before a team relies on structured outputs to limit what Claude returns in a non-promptable offering, it should confirm that the feature is unaffected in its own setup. The guardrail in question has Claude return values, such as product IDs, for code to look up. One configuration can turn off or alter structured outputs with some models, along with other features: the use of a customer-managed key. Teams with that key need to review its effects first.